**We run a mix of Macs and Windows PCs and I'd love one way of writing list-type settings for Claude Desktop. Is there a format both accept? Our Mac admin prefers real plist arrays.**

Use a JSON string. For array- and object-typed keys in Claude Desktop on third-party (3P), that is the portable encoding, and it works on every platform. In a `.mobileconfig`, it is one `<string>` element containing `[...]` or `{...}`:

```xml
<string>["claude-sonnet-5","claude-opus-5"]</string>
```

On Windows, the same JSON text goes in a `REG_SZ` value.

Your Mac admin's preference is valid too. A macOS profile may carry the value as a native `<array>` or `<dict>`, and the app reads it as the equivalent JSON.